**Our backend is TypeScript, and every Claude Models API example I've seen is Python. What are the methods called on my side?**

They have the same names. The TypeScript SDK mirrors the Python SDK here: `models.retrieve` fetches the metadata of one model, such as `claude-opus-4-8`, and `models.list` covers all models. Pagination carries over as well, because the TypeScript list call auto-paginates when you iterate it, just as the Python one does. You can therefore read a Python example that calls `client.models.retrieve("claude-opus-4-8")` or `client.models.list()` and look for those very method names in TypeScript.